**Is there anything in the Claude marketplace that helps me tell whether a link or message is a scam before I click on it?**

Yes. McAfee has a listing in the Claude marketplace on claude.com, and its tagline reads "Instant scam protection for messages, links, and more." According to McAfee's listing, it brings real-time scam detection directly into Claude, so that you know what to trust before you click. The idea, as the listing puts it, is to steer clear of scams while you chat: the check happens inside your Claude conversation. The marketplace page offers an "Add to Claude" option for it.